# How to check your own MCP server before adding it to Claude for M365

The Claude for M365 add-ins (Claude for Excel, PowerPoint, Word and Outlook) call connectors, which are MCP servers, from `https://pivot.claude.ai` in a browser. When the add-ins run on a third-party platform (Amazon Bedrock, Google Cloud Vertex AI, Microsoft Foundry or an LLM gateway), an IT admin should check the following before listing a server in `mcp_servers`.

**1. Send a CORS preflight.** A preflight is the `OPTIONS` request that a browser makes to learn whether a cross-origin call is allowed. Imitate it from a terminal:

```bash
curl -si -X OPTIONS https://mcp.example.com/mcp -H "Origin: https://pivot.claude.ai" -H "Access-Control-Request-Method: POST" -H "Access-Control-Request-Headers: content-type,mcp-protocol-version"
```

The two names at the end are the headers that the add-in sends to every server. Append any others that apply to yours, such as `mcp-session-id`, `authorization`, or the names in the entry's `headers`.

**2. Read the reply.** Three things are required together: a 2xx status, `Access-Control-Allow-Origin` equal to `https://pivot.claude.ai` or `*`, and an `Access-Control-Allow-Headers` value that covers every name you sent. A pass proves only the preflight, and the responses to the `POST` requests still need their own CORS headers.

**3. Check who handles sign-in.** If users are to sign in through Microsoft Entra ID, the MCP server can't name Entra ID itself as its authorization server, because Entra ID doesn't offer dynamic client registration. Run an authorization server of your own that meets the add-in's OAuth sign-in requirements and redirects users to Entra ID.